**Q: I installed a Claude Code plugin whose repo has big assets, and those files are just tiny placeholders on disk. Did the install break?**

If the repository stores those assets with Git LFS (Large File Storage), you're seeing pointer files, and that's expected. Claude Code 2.1.274, released September 17, 2026, changed plugin clones and marketplace clones to leave Git LFS files as pointers instead of downloading their contents.

To get the real files, run this in the checkout:

```bash
git lfs pull
```

The change applied to both kinds of clone, so a marketplace repository that keeps files in Git LFS needs the same command in its own checkout before those files are present.